A data engineer is asked to have a nightly Go job pull the lists about user eligibility from Anthropic's API: discover which exist, look one up, and save its contents for a report.

The Anthropic Go SDK offers this in beta as `client.Beta.UserProfiles.EligibilityLists`, with three GET methods:

- `List` calls /v1/user_profiles/eligibility_lists and returns `*pagination.PageCursor[anthropic.BetaEligibilityList]`.
- `Get` calls /v1/user_profiles/eligibility_lists/{eligibility_list_id} and returns `*anthropic.BetaEligibilityList`.
- `Download` calls /v1/user_profiles/eligibility_lists/{eligibility_list_id}/content and returns a raw `*http.Response`.

`Get` and `Download` take an `eligibilityListID`. None of the three has a user profile ID as a positional argument. For the saved contents, he uses `Download` and reads the body:

```go
// query is an anthropic.BetaUserProfileEligibilityListDownloadParams
resp, err := client.Beta.UserProfiles.EligibilityLists.Download(ctx, eligibilityListID, query)
if err != nil {
	return err
}
defer resp.Body.Close()
data, err := io.ReadAll(resp.Body)
```